**Questions and answers on data traps in the /alts-brief skill**

The /alts-brief skill, from Anthropic's Claude for Financial Advisors plugin, instructs Claude on reading alternative-investment data from iCapital, Addepar and CAIS. Several instructions address ways in which platform data can mislead.

*Does a negative amount show which way money moved?*
Not reliably. The skill has each transaction classified by its type, whatever its sign.

*Is the first transaction in the list the newest?*
It may only be the most recently edited. Claude is told to sort by trade date before describing any activity as "recent".

*Why might called-to-date look too low?*
Some platforms compute called-to-date, paid-in and total commitment over the query window. A trailing-12-month pull can therefore understate called-to-date or show commitments as zero. The skill calls for an inception-wide window, a stored lifetime-total field where one exists, a cross-check when two sources carry the figure, and disclosure of any disagreement. Windowed figures state their window.

*Can Claude correct an IRR (internal rate of return) that looks wrong?*
No. IRR, TVPI, DPI and RVPI (total value, distributions and residual value to paid-in) are reported as the platform computed them, with the platform cited. Ranking and narrating are allowed, such as best and worst or early vs. mature, but recomputing or deriving a metric is not. Claude is to check whether IRR arrived as a decimal fraction before display, and to flag an implausibly large value as reflecting an early or unusual cost basis.

*Is there a quarterly IRR?*
Returns are inception-to-date, so none exists to report and none is computed from period figures.

*Can net and gross figures be compared?*
The brief says which basis each figure uses and keeps the two out of the same comparison.